The "Reference" section of the skill template in Anthropic's single agent loop kit (GitHub repository anthropics/single-agent-loop-kit) holds links rather than long text. It points to files in the skill's own folder that contain lengthy material such as policies, tables and specs, so those files are read only when needed. The example path that the template gives is `reference/policy.md`:

```markdown
## Reference

Link files in this folder for long material (policies, tables, specs), so they are only
read when needed: `reference/policy.md`.
```